**The Clear Street plugin's tools, compared by group**

The Clear Street plugin for Claude lists 23 tools. Sorted by subject, they fall into four groups. "Instrument" is the word the tool names use for the things being researched; the plugin's stated focus is stocks and options.

| Group | Count | Tools |
|---|---|---|
| Account | 6 | `list_accounts`, `get_account_balances`, `get_account_positions`, `get_orders`, `get_order_by_id`, `get_portfolio_history` |
| Finding and looking up instruments | 5 | `search_instruments`, `screen_instruments`, `get_instruments`, `get_instrument_by_id`, `get_option_contracts` |
| Instrument financials and events | 7 | `get_instrument_fundamentals`, `get_instrument_balance_sheets`, `get_instrument_income_statements`, `get_instrument_cash_flow_statements`, `get_instrument_analyst_reporting`, `get_instrument_events`, `get_all_instrument_events` |
| Market data and news | 5 | `get_market_data_snapshot`, `get_market_data_daily_summary`, `get_market_hours`, `get_clock`, `get_news` |

The financials and events group is the largest. It has a separate tool for each of three financial statements, namely balance sheets, income statements and cash flow statements, and it has two event tools.

Some naming patterns repeat across groups. Both orders and instruments come as a pair, with a plural tool (`get_orders`, `get_instruments`) beside a tool ending in `_by_id` (`get_order_by_id`, `get_instrument_by_id`). Twenty of the 23 names start with `get_`; the three exceptions are `list_accounts`, `search_instruments` and `screen_instruments`.

Only one tool name mentions options, and that is `get_option_contracts`. Two names begin with `get_market_data_`, one for a snapshot and one for a daily summary, and they sit alongside `get_market_hours`, `get_clock` and `get_news`.